An agent can only pace its tool calls against a token limit, and finish ahead of it, if it knows how many tokens are left. The TypeScript Agent SDK can pass that information along: you set a budget in tokens that lives on the API side, and the model is informed of the remainder. The option for this is `taskBudget`, an object whose `total` field holds the token count. It is an alpha feature and stays unset unless you provide it.

```typescript
const options = {
  taskBudget: { total: 50000 }, // tokens
};
```